On a freshly set-up Windows laptop, Grace wants typos marked in her Claude Code prompts and wonders whether she has to install anything first.

She does. Spell checking in the Claude Code prompt input relies on an external program: aspell, hunspell, or ispell must be installed and on her `PATH`. Claude Code looks for them in that order and runs the first one it finds. This holds on every platform, and on Windows a `.cmd` shim installed by a package manager counts.

To confirm that the program she installed is reachable, Grace runs the matching command in her terminal:

```bash
aspell --version
hunspell --version
ispell -v
```

If she has both aspell and hunspell, Claude Code picks aspell unless the `checker` field of the `spellcheck` setting names another. Spell checking is off by default, so she still has to enable that setting.